**Getting a 400 on `sessions.create()` after adding a `model` override. The coordinator agent saved without complaint. Why now?**

Check whether your override changed an inference geography pin. Claude Managed Agents (beta) requires `model.inference_geo` to match between a coordinator and all the agents on its roster (the agents it delegates to): all the same value, or all unset. The API returns a 400 validation error for a mismatched roster at two points. One is when the agent is saved. The other is at session creation, when a `model` override changes any of the pins.

A roster that was valid at save time can therefore fail later. Session overrides apply to the coordinator and its `self` copies, while roster agents referenced by ID keep their own configuration. Make the override leave the coordinator's pin consistent with its roster members' pins.